The `matter-update` skill of the litigation-legal plugin in anthropics/claude-for-legal treats the matter slug as a required input. The slug is the identifier under which a matter appears in the log and in its folder. When a user invokes the skill without one, Claude is told to ask for it and to present a short list of recently updated matters from which the user can pick.